Commuters use a crossword-hint app between train stops, and its developer wants Claude Opus 5.5 (`claude-opus-5-5`) to skip the deliberation and just produce a nudge. She spends an afternoon hunting for the switch that stops the model from reasoning before it answers.

That switch does not exist for this model. Claude Opus 5.5 uses adaptive thinking, meaning the model decides for itself how much to think, and adaptive thinking is always on. It can't be turned off.

What she can control is depth. The effort parameter steers how much Claude Opus 5.5 thinks, and on the Claude API its default for this model is `medium`. To make the hints involve less reasoning, or to make a harder cryptic-clue mode involve more, she adjusts effort on those requests instead of looking for a way to disable thinking.